Late in the month, a mobile developer named Hana notices that Claude has gone quiet on her pull request. It had been answering reviewer notes with commits all week, and now nothing happens.

The first place to look is the pull request itself. PR Steward, the Claude feature that pushes those commits, posts a comment there when it reaches a spend limit. If the limit is PR Steward's monthly limit or the organization's usage-credit limit, PR Steward has paused.

A pause of this kind lifts once usage credits can pay for the work again. PR Steward then picks up at the next push or comment on the pull request. Hana asks an administrator about the monthly limit, which is changed in **Organization settings > Usage**, under **Services**, in the **PR Steward** row. When credits can pay again, her next push brings PR Steward back.